**`num_allowed_hosts` is missing on one of our `environment_created` records. Bug?**

Not necessarily. In Compliance API activities (`GET /v1/compliance/activities`), `num_allowed_hosts` belongs to the `anthropic_cloud` config, which summarizes an Anthropic-hosted environment, and it gives the number of hosts on that environment's allowlist. The field is unset when the networking mode carries no allowlist.

Its type is an optional number or null, so code that reads it has to accept a missing or null value. Read it together with `networking_type`, the field in the same config that states the networking mode. Also check the config's `type`: the `byoc` and `bridge` configs list only `type` and never include a host count.